**Q: We call Claude Sonnet 4.6 as `claude-sonnet-4-6` on the Claude API. I assume I can reuse that ID as is when we move to Amazon Bedrock?**

No, Amazon Bedrock needs a different identifier. Claude Sonnet 4.6 is served there on the `bedrock-runtime` endpoint, which covers the InvokeModel and Converse APIs, and it uses a Bedrock-style model ID:

```
global.anthropic.claude-sonnet-4-6
```

Swap that in wherever your Bedrock calls name the model. The plain `claude-sonnet-4-6` ID is the one for the Claude API, Microsoft Foundry, Claude Platform on AWS and Claude Models on Google Cloud. If your application targets several platforms, store the model ID per platform so that the Bedrock path gets the `global.anthropic.` prefix.